**I want a helper that turns Claude API model IDs into the form Google's Agent Platform expects. What's the rule?**

On Claude Models on Google Cloud (Google managed), the rule depends on the model's generation. For models earlier than Claude 4.6, take the Claude API ID and swap the hyphen that precedes the snapshot date for `@`:

```
Claude API ID:   claude-haiku-4-5-20251001
Google managed:  claude-haiku-4-5@20251001
```

Only that one hyphen changes, and the rest of the ID stays as it was. For Claude 4.6 and later models, the helper should return its input untouched, because those models keep their Claude API IDs on the Google managed offering. Skip the helper for Claude Models on Google Cloud (Anthropic managed), which takes Claude API IDs as they are.